# Decision Guide: What to Fill In When Evidence Varies

The Brand Guidelines Output Template (`guideline-template.md`) belongs to the guideline-generation skill of Brand Voice, a Claude Cowork plugin by Tribe AI that is stored in Anthropic's knowledge-work-plugins GitHub repository. It is raw markdown to be filled from discovered and analyzed sources, and several fields depend on what evidence exists.

**Is there no data for a section?** Omit it. The template says to leave such sections out rather than include empty placeholders.

**Is transcript data available?** If so, give each key message pillar (a recurring message in the Messaging Framework) its frequency in conversations as a percentage. Without transcript data, that field does not apply. A pillar's core idea, when to use it and example phrasing carry no such condition.

**Is outcome data available?** Only then rate a pillar's effectiveness as High, Medium or Low.

**Has conversation analysis been done?** "Language That Works" ranks language by effectiveness from that analysis, if it is available. Its three groups are top phrases (context and why they work), questions that engage (the typical outcome), and objection handling patterns (the objection, how top performers respond and why it works).

**What supports a voice attribute?** Every "We Are" attribute carries an evidence field, holding a source quote or pattern with citation, and a confidence of High, Medium or Low. These accompany what the attribute means, how it shows up in content, and what to avoid, which expands the "We Are Not" counterpart.

**Is this an update?** In Generation Metadata, increment the version number and give the date of the version being replaced. The same block records the created date, the sources analyzed, counts of documents processed and conversations analyzed, whether a discovery report was used, and overall confidence.